`yelp_search_local_businesses` is the single tool listed for the Yelp plugin in the Claude marketplace. It appears under the "Tools" heading of the plugin's page at claude.com/marketplace/plugins/yelp, and no other tool is named there.

```
yelp_search_local_businesses
```

The plugin that it belongs to can be added to Claude to discover and connect with local service professionals, restaurants and other nearby businesses.